**A limit on efficiency gains at Canto**

Efficiency won at the customer's expense counts as failure, according to the head of a digital asset management company that rebuilt its operations around agents on Claude. That view belongs to Wain Kellum, CEO of Canto since August 2022. When Anthropic asked him in a "Voice of the CEO" interview what he was still working out, he added to his answer that "the customer experience matters more than efficiency," setting that priority for Canto's shift to an operating model run heavily through AI agents.